**Telling a non-automatic resolution from a pending spend limit request**

A spend limit increase request can be settled by an API call that approves or denies it, by an admin working in claude.ai, or by Anthropic. The Claude API reports all three of these outcomes the same way, and it uses a different variant only for automatic approval. The shared marker is `"type": "decision"` inside the request's `resolution` field. A request that is still pending shows `null` in `resolution` instead.